**Q: Which dependencies do Java, PHP, Ruby and Rust need for Claude in Amazon Bedrock? Is it a single package each?**

Each of these four installs lists two dependencies. For Java, add the core SDK and the Bedrock artifact, both at version 3.27.0, with either Gradle or Maven. In Maven, the group ID is `com.anthropic` and the artifact IDs are `anthropic-java` and `anthropic-java-bedrock`. In Gradle:

```kotlin
implementation("com.anthropic:anthropic-java:3.27.0")
implementation("com.anthropic:anthropic-java-bedrock:3.27.0")
```

PHP and Ruby pair the Anthropic SDK with an AWS library. Rust turns on the `bedrock` feature and adds `tokio`:

```bash
# PHP
composer require anthropic-ai/sdk aws/aws-sdk-php

# Ruby
bundle add anthropic
bundle add aws-sdk-core

# Rust
cargo add anthropic --features bedrock
cargo add tokio --features macros,rt-multi-thread
```